**Catching configuration mistakes in Claude Code**

Two kinds of configuration error received checks in Claude Code during August 2025. Invalid fields in `.claude/settings.json` files were prevented by validation from version 1.0.82 (August 16, 2025). Badly written permission rules were addressed by version 1.0.97 (August 29, 2025), in which a command checked their syntax and proposed corrections. That command was `/doctor`.